# Troubleshooting List Plugin Versions requests

This entry covers `GET /v1/organizations/plugins/{plugin_id}/versions` in Anthropic's Plugins API. The API is limited to Claude Enterprise organizations. Claude Platform (Claude Console) organizations and organizations with HIPAA readiness enabled do not have it.

**A 400 after adding `organization_id`.** This query parameter names the organization to read, and it has two valid formats: the organization's UUID, or its ID beginning with `org_`. Anything else, such as an organization's name, gets a 400.

**A 404 after adding `organization_id`.** Check three causes.

1. The key is not allowed to read other organizations. That ability belongs only to a `read:org_audit` or `read:compliance_org_data` key created for all of a parent organization's linked organizations. Other keys may give just their own organization's ID.
2. The named organization is not a child of the key's parent.
3. The Plugins API is not available in the named organization.

**No `organization_id` was sent.** Keys that lack an organization of their own must include the parameter every time.

**The scope may be wrong.** An Admin API key needs `read:plugins` or `read:org_audit`. A Compliance Access Key needs `read:compliance_org_data`, and that scope counts only during the time the Compliance API is enabled.

**Headers may be incomplete.** The beta header `anthropic-beta: ce-plugins-2026-09-01` is optional, but a request that drops it has to include `anthropic-version`. If someone removed the beta header from a script, confirm that a version header such as `anthropic-version: 2026-10-21` is present.